A project-management product gives its Claude assistant a different list of callable actions depending on each user's role. In Python, the request is assembled with:

```python
tools=build_tools(user)
```

The system prompt is identical for everyone and marked for caching, yet users with different roles never benefit from each other's requests.

Claude API prompt caching matches the prompt as a byte-exact prefix, and the prompt renders in the order `tools`, then `system`, then `messages`. Tool definitions sit at position 0. When the tool set varies per user, the very start of the prompt differs, so nothing caches across users, including the shared system prompt behind it.

The fix is to send one fixed tool set for all users and serialize it deterministically, sorted by name. Role information can travel as message content after the last `cache_control` breakpoint, the marker that ends the cached portion.